Two workstations at a game studio received the same managed settings file. One follows the studio's Enterprise Admin Console once its developer signs in. The other, which hasn't been updated in a while, acts as if the console didn't exist. Tomasz, the systems administrator, checks the JSON for typos and finds none.

The likely cause is the Claude Code version. The file names the studio's organization in `allowedAdminConsoleOrgUUIDs`, the managed setting for computers that follow the console while developers still need `ANTHROPIC_API_KEY`, `ANTHROPIC_AUTH_TOKEN`, or `apiKeyHelper`. That setting requires Claude Code 2.1.336 or later. Earlier versions ignore it, so the computer ignores the console.

Tomasz updates the older workstation to 2.1.336 or later. To check the result, its developer signs in and runs `/status` in Claude Code, where the **Setting sources** row should include `Enterprise managed settings (remote)`.